**"Your GitHub organization has an IP allowlist that is blocking Claude"**

Claude Code displays this message when a command that starts a cloud session, such as `/autofix-pr`, is refused repository access by your GitHub organization's IP allow list:

```text
Your GitHub organization has an IP allowlist that is blocking Claude. Add Claude's IP ranges to your GitHub allowlist.
```

Ask an owner of your GitHub organization or enterprise to allow Anthropic's outbound IP addresses. After the change is made, run the command again.